A marketing manager at a language school suspects that part of his ad budget is going nowhere. He would like help moving money around and starting a new campaign, yet he does not want any software altering live ads before he has seen the plan.

GoMarble, a plugin in the Claude marketplace, addresses both concerns according to its listing. It can cut wasted spend, shift budget, and launch and edit campaigns on Meta and Google. Those two are the platforms the listing names for launching and editing campaigns. The listing also sets the order of events: changes "are proposed first and applied only after you approve them." In practice, the manager would see a proposed budget shift or campaign edit from GoMarble inside Claude, and the change would be applied only after he approved it.